**Decision guide: "remove it" means different things in an EFS S3 setup**

When someone asks how something gets removed from a customer-held Amazon S3 setup for Enterprise Frontier Safeguards (EFS), first ask what the object is. The Terraform setup file gives a separate answer for each kind.

**Is it a media object version?** The media-erasure role handles it. That role lists versions and permanently deletes them with `s3:DeleteObjectVersion`, only under `media/*` and `safeguards-data/media/*`. It cannot read or write objects, and it has no action on the KMS key that the `KeyArn` output identifies as the bucket's encryption key.

**Is it a review case, summary or notice?** The review role handles it, but only in a session whose source identity, the label for the session's purpose, is `anthropic-efs-review-removal`. That session lists and deletes versions under `review-cases/*`, `review-summaries/*` and `review-notices/*`. Plain `s3:DeleteObject` appears nowhere in the review policy.

**Is it a review response?** The review policy allows no deletion under `review-responses/*`.

**Is it an IAM role?** Check the dependency before planning a destroy:

```hcl
resource "aws_iam_role" "transcripts_and_review" {
  for_each   = local.transcripts_and_review_roles
  depends_on = [aws_s3_bucket_policy.retention, aws_iam_role.anthropic]
```

Destroying the five retained-data roles in `aws_iam_role.anthropic` removes the transcripts and review roles as well. All seven are named `anthropic-efs-<role_digest>-<role>`, so the names do not reveal the two groups.

To confirm which setup is under discussion, read the outputs `BucketName`, `BucketRegion` (one region for bucket and key) and `TemplateVersion` (the file's version).